**Onboarding Note: What Goes Into a Claude Managed Agents Session**

New teammates often ask what a session consists of, so here is the inventory. A session, served at `/v1/sessions`, is a stateful interaction with an agent, and its output is a stream of events.

Three inputs define it. The first is the ID of an agent that already exists. The second is an environment, which is a template managed at `/v1/environments` that specifies how containers get provisioned. A container is the isolated compute instance in which the agent's tools execute. The third input is the set of initial instructions.

Because the session points at an agent by ID, the first request in any flow is fixed:

```
POST /v1/agents
```

The `model`, `system` and `tools` settings are placed on that agent object. A session may override them, but the override applies to that one session only.

A session also carries three other things:

- **Resources.** These are files, repos and memory stores, and they are attached at startup.
- **Vault IDs.** Each one is a reference to MCP credentials.
- **The conversation.** This is the event stream, covering both the events you send in and the events that come out.

Suppose you are asked to have an agent work on a particular repository. The repository is a session resource attached at startup. The system prompt that tells the agent how to behave is set on the agent object, and the container configuration comes from the environment template.